**Taking back a rewrite you don't like**

Late in the evening, a freelance consultant asks Claude to draft a new clause in his services agreement. The clause appears as marked-up text, he reads it, and he decides the earlier version was better. He looks for a special button in the sidebar to take it back.

He can use the shortcut he already knows. In Claude for Word, the Word add-in for Pro, Max, Team, and Enterprise plans, tracked changes mode records Claude's edits as tracked revisions, with old text shown as a deletion and new text as an insertion. To revert such an edit, use Word's standard undo: Ctrl+Z on Windows or Cmd+Z on Mac.

The consultant is on a Mac, so he presses Cmd+Z. His colleague on a Windows laptop would press Ctrl+Z for the same result.